Sketching a script for a staffing agency's skills database, a Python developer begins a `while` loop to track pages, worried that a limit of 1,000 would cut off the agency's Claude Academy course records.

The Python SDK makes that loop unnecessary. Iterating over the Admin API's enrollments list fetches further pages automatically, so `limit` sets the page size and not the total.

```python
import anthropic

client = anthropic.Anthropic()

for enrollment in client.organization.academy.enrollments.list(
    order_by="updated_at", order="asc", limit=1000
):
    if enrollment.actor.type == "user_actor":
        print(enrollment.actor.user_id, enrollment.course_id)
```

Each enrollment is one member's record in one course. The client reads its key from the `ANTHROPIC_API_KEY` environment variable, which must hold an Enterprise Admin API key with the `read:academy` scope. Use the latest SDK, or the latest `ant` CLI if working from a terminal. The endpoint serves only Claude Enterprise organizations, and not those with HIPAA readiness enabled.